Before every run, a Python script that sorts a bike shop's repair requests unsets an exported API key variable. Its author fears that the key will override the AWS profile he wants to use with Claude Platform on AWS.

The cleanup is unnecessary once the profile is passed to the client, because arguments given at creation outrank the environment. The beta `AnthropicAWS` client resolves credentials in this sequence:

1. `api_key`
2. `aws_access_key` with `aws_secret_key`
3. `aws_profile`
4. the `ANTHROPIC_AWS_API_KEY` environment variable
5. the default AWS credential provider chain

```python
from anthropic import AnthropicAWS

client = AnthropicAWS(aws_profile="shop", aws_region="us-west-2")
```

Here the profile wins over the exported key. If the script passed no credentials, `ANTHROPIC_AWS_API_KEY` would be chosen ahead of the default chain.